Every student in a differentiated social studies lesson, whatever the tier, gets the same vocabulary glossary, sentence stems, open-ended reflective prompt and "If you finish early" anchor task. Sameness is built in because these elements are drawn from one `shared` store of content, and their presence on all tiers answers rubric O5, which calls for UDL across all tiers. Teacher notes, look-fors and rationale stay off student pages. Those pages are `worksheet_group_a`, `worksheet_group_b` and `worksheet_group_c` in Anthropic's `k12-lesson-differentiation` skill.